Starting from Claude Haiku 3 or Claude Haiku 3.5 makes the path to Claude Haiku 5.5 longer than starting from Claude Haiku 4.5. The full set of Claude Haiku 4.5 migration changes still has to be made, and two tools need newer versions if the code uses them. For code execution, `code_execution_20250522` gives way to `code_execution_20250825` or later. For the text editor tool, the target version is `text_editor_20250728`.